**Research questions compared with other requests in the CoCounsel Legal plugin for Claude**

The CoCounsel Legal plugin brings Westlaw Deep Research into Claude for CoCounsel Legal subscribers. It is meant for questions that can be answered from the materials its reports cite: case law, statutes, regulations, administrative materials, secondary sources, Practical Law and current awareness content, JD Supra included. Requests that look similar on the surface can land on opposite sides of that line.

| Suited to the plugin | Not an intended use |
|---|---|
| How courts have ruled on an issue | Analytics: "How often has Justice Scalia ruled in favor of...?" |
| What authority supports or challenges a position | Outcome prediction: "How likely is plaintiff to prevail on summary judgment?" |
| The governing standard for an issue in a particular jurisdiction | Calculation: "What is the last possible filing date if...?" |
| The elements or defenses of a claim | Drafting a legal document, form or template |
| How a statute, regulation or doctrine is being interpreted and applied | A general legal definition that needs no current authority |
| The arguments on both sides of an unsettled question | A command to carry out a task: "Send me an email about X case" |

One more exclusion sits close to the first row. Asking how courts have ruled on an issue is a research question that the plugin suits, but asking for information about a specific judge, attorney or party is not an intended use.